`ending_at` closes the date range on reads of `GET /v1/organizations/analytics/cost` and `GET /v1/organizations/analytics/usage` in Anthropic's Usage and Cost Analytics API, and `starting_at` opens it. When the two reports are divided to derive effective Claude API per-token rates, both ends of the range should fall on UTC midnights. A second rule applies to `ending_at`: compare the `data_refreshed_at` values that the two endpoints have returned, take the earlier one, and set `ending_at` at or before it.